"Exceeded maximum execution time" appears in Claude for Google Workspace, the beta Claude sidebar for Google Docs, Sheets, and Slides, when an operation hits Google's limit. Google allows a single extension operation to run for six minutes, and a task may also simply stop partway for the same reason. Ask Claude to continue, or break the request into smaller steps, for example one tab or ten slides at a time.